A platform engineer works at a company whose Claude setup keeps no data at all after processing. He notices that certain models are out of reach for his organization and suspects a misconfigured account.

The likely cause is the retention setting. His company has zero data retention (ZDR) enabled, and the models that Anthropic designates as Covered Models require 30-day data retention. The two conflict, so Covered Models aren't available while ZDR is enabled. The one exception is an organization that Anthropic has expressly authorized to use them with ZDR.

The engineer can check whether the models he is missing are on Anthropic's list of Covered Models in the Claude Help Center. If they are, his organization needs either the 30-day retention that these models require or Anthropic's express authorization to use them with ZDR.